Two of the six blocks under `sources.model` and `sources.instructions` have nothing documented inside them in Anthropic's Terraform resource for Claude Tag Slack channels, `anthropic_beta_claude_tag_slack_channel`. The other four, `slack_channel`, `slack_grid_channel`, `slack_parent_channel` and `slack_workspace`, each list a nested attribute such as an identifier. The pair with no listed attributes is `default` and `slack_default`.

```text
sources.model.default
sources.model.slack_default
sources.instructions.default
sources.instructions.slack_default
```